**Sparing MCP SDK users from hand-written guards**

Developers using a Model Context Protocol (MCP) SDK would otherwise check the shape of every `structuredContent` value themselves once the field is typed `unknown`. Typed helpers, such as generics over the tool's `outputSchema`, remove that chore, and maintainers SHOULD offer them where ergonomic. Release notes SHOULD also explain the migration, as the type change breaks existing typed source code. Both recommendations accompany an update of generated types, with `structuredContent` as `unknown` and `inputSchema` and `outputSchema` open-ended, in SEP-2106, a proposal created 2026-01-06 with Final status.